The Cloudinary Asset Management MCP Server is described in its Claude marketplace listing as "A comprehensive MCP server for managing your Cloudinary assets." The assets in question are images, videos and files. According to the same listing, the server is used for four kinds of work on them: uploading, organizing, searching and transforming. The listing calls the tools that do this work "AI-powered tools."